**A conversation about a connector review that seemed stuck**

Dana and Luis work on a product whose connector is listed in Claude. They want Anthropic to turn on sign-up from the connector, the beta dialog box that offers **Continue with Claude** to people adding it.

**Luis:** I can't find our connector in the Claude Console. I'm an Admin on claude.ai. Isn't that enough?

**Dana:** No. A single Claude account needs two roles: Admin in the Console organization, and a role that manages the listing in the claude.ai organization that owns it. We're on a Team plan, so that second role should be Owner or Primary owner, and Enterprise is the same. The claude.ai Admin role can't manage listings, and a custom role might not work. My account has both roles, so I submitted the request.

**Luis:** How?

**Dana:** First I switched to our organization's default workspace, since a request from any other workspace fails. On the OAuth app's **Settings** tab I clicked **Submit for review** under **Connectors**. The **Submit connectors for review** dialog box takes up to 10 connectors whose servers use the app's client ID. I picked ours and clicked **Submit for review**.

**Luis:** Did a result arrive by email?

**Dana:** Anthropic doesn't email it. The **Sign-up with Claude** column in the connector's row shows it. **In review** means Anthropic is looking at the connector. **Live** means users get the dialog box within about 2 hours, and we test from the listing the moment it shows up. **Not approved** means we ask Anthropic support why, and we can request review again.

**Luis:** And if it says **Test link only**? Do we resubmit?

**Dana:** No. That label means the dialog box appears only on the test page, and an approved connector keeps it until Anthropic turns the dialog box on. Anthropic support can tell us whether ours was approved.